**How to make a tool callable from Claude's code (Python SDK)**

Programmatic tool calling lets Claude call your tools from code that runs in a code execution container. These steps turn it on for a sales database tool on the Claude API.

1. Include the code execution tool, at version `code_execution_20260120` or later. The feature requires it.
2. Add `allowed_callers: ["code_execution_20260120"]` to your own tool's definition. This field is what makes the tool callable from within code execution.
3. Send the request.

```python
client = anthropic.Anthropic()

response = client.messages.create(
    model="claude-opus-5-6",
    max_tokens=4096,
    messages=[
        {
            "role": "user",
            "content": "Query sales data for the West, East, and Central regions, then tell me which region had the highest revenue",
        }
    ],
    tools=[
        {"type": "code_execution_20260120", "name": "code_execution"},
        {
            "name": "query_database",
            "description": "Execute a SQL query against the sales database. Returns a list of rows as JSON objects.",
            "input_schema": {
                "type": "object",
                "properties": {
                    "sql": {"type": "string", "description": "SQL query to execute"}
                },
                "required": ["sql"],
            },
            "allowed_callers": ["code_execution_20260120"],
        },
    ],
)

print(response)
```

4. Read the response. Once the code that `claude-opus-5-6` wrote calls `query_database`, execution pauses. The response carries `stop_reason: "tool_use"`, a `container` ID, and a `tool_use` block for `query_database`. That block's `caller` field identifies the code execution run that made the call.
5. Run the SQL in your application and send back the tool result. The paused code needs that result in order to continue and complete.

The text of the `tool_result` you return is what the code receives, as a string. Since this tool's description promises JSON rows, the code can parse the string with `json.loads`.